**Worked example: scopes for a Zoom Contact Center outbound campaign tool**

Suppose a developer is writing a tool that creates an outbound campaign in Zoom Contact Center, creates a campaign contact list, adds contacts to it and then changes the campaign's status. The scopes below come from `skills/oauth/references/granular-scopes.md` in the Zoom plugin, found at `partner-built/zoom-plugin` in Anthropic's knowledge-work-plugins repository. That file maps endpoints to granular OAuth scopes, and every Campaigns scope in it reads `contact_center:<action>:<resource>:admin`, with read, write, update or delete as the action.

Three resources are involved: `outbound_campaign` for the campaign, `outbound_campaign_contactlist` for a contact list, and `outbound_campaign_contacts` for the individual contacts on a list.

1. Creating the campaign needs `contact_center:write:outbound_campaign:admin`.
2. Creating the contact list needs `contact_center:write:outbound_campaign_contactlist:admin`.
3. Creating a contact on that list needs `contact_center:write:outbound_campaign_contacts:admin`, because contacts are a separate resource from the list that holds them.
4. Changing the campaign's status needs `contact_center:update:outbound_campaign:admin`, the same scope that updates the campaign itself.

If the tool also shows existing campaigns, it adds `contact_center:read:outbound_campaign:admin`, which serves both getting one campaign and listing them. A cleanup feature would add a delete scope for each thing it removes:

```
contact_center:delete:outbound_campaign:admin
contact_center:delete:outbound_campaign_contactlist:admin
contact_center:delete:outbound_campaign_contacts:admin
```

Lists and contacts also have their own read scopes (get or list) and update scopes, built on the same two resource names.